**`errored` with `scan_unavailable`: an undetermined state**

`status: errored` combined with `reason: scan_unavailable` is the one `content_scan` state where the Claude Enterprise Plugins API response does not show whether the scan withholds the plugin from members. While content scanning is on, asking to serve such a version makes the API check the scan again, and the result determines the response. You get `503` if the result remains unavailable, or `400 scan_failed` if the scan could not run.